**Asked by a skeptic:** Anthropic already recommends prompt language for code review on Claude Sonnet 5. Why would I bother measuring after I paste it in?

**Answer:** Because the gain should be confirmed on your own cases. Iterate on the prompt against a subset of your evals or test cases, and check whether recall or F1 score improves. Recall is the share of real bugs that the review reports, and F1 combines recall with precision. These metrics matter here since Claude Sonnet 5 under a conservative prompt typically gains precision while measured recall can fall. A subset is enough for this iteration: run the old and new prompts on it, compare recall or F1, adjust the wording, and repeat.